Skills in Claude Code Desktop, the Code tab of the Claude desktop app, are reusable prompts. You invoke one whenever you need it, which makes skills a fit for repeatable tasks. A code review checklist and a set of deployment steps are typical examples. Custom skills and plugin skills can be browsed next to the built-in commands by typing `/` or by clicking **+** → **Slash commands**. Claude Code Desktop is available with a Pro, Max, Ultra, Team, or Enterprise subscription.